**Percentile fields in MCP Inspector load-test latency**

`p50`, `p90`, `p95`, `p99` and `p999` (the 99.9th percentile) are the latency percentiles in an MCP Inspector load-test summary, computed by nearest rank. The first 10,000 latencies of each kind, successful and failed, are stored exactly, which makes a short run's percentiles exact. Latencies beyond that fold into a histogram whose percentiles stay within 1% of the exact value, so memory remains bounded however long the run lasts. `min`, `max` and `mean` are exact in every run.